After swapping Claude Opus 5 for Claude Opus 5.5, the developer of a market-research report generator changed only the model name. The code never specified how thorough the model should be, so the developer assumed that setting had stayed put.

The default moved. Effort, the parameter controlling how many tokens Claude spends, defaults to `high` on Claude Opus 5 and earlier Opus models and to `medium` on Claude Opus 5.5. A request without `effort` (`Effort` in C# and Go) therefore runs one level lower.

Claude Opus 5.5 supports all five levels, and `medium` is the recommended start. The developer should test several levels on real report tasks instead of reusing an earlier model's setting, and set a large `max_tokens` at `xhigh` or `max`.

```python
# Python SDK
client = anthropic.Anthropic()

response = client.messages.create(
    model="claude-opus-5-5",
    max_tokens=4096,
    messages=[{"role": "user", "content": "Outline a report on the e-bike market."}],
    output_config={"effort": "medium"},
)
```